**Can I count read-only mode as our safeguard against losing a workspace's Claude Tag data?**

Don't rely on it for that. While Claude Tag read-only mode is on, disconnecting a workspace or Enterprise Grid in claude.ai is refused, which can make the connection look fully protected. Uninstalling Claude's Slack app is a separate action, and the mode allows it. An uninstall can disconnect the workspace and delete that workspace's data.

So even with the mode on, a person who uninstalls the app in Slack can cause the loss you want to prevent. Read-only mode comes with the Claude Tag API, which is in beta and available only to Claude Enterprise organizations.